**Q: Printing `event.text` isn't how it works, apparently. Where's the agent's reply hiding in these stream events?**

One level deeper. In Claude Managed Agents (beta, header `managed-agents-2026-04-01`), the agent's words arrive in `agent.message` events. Each has a `content` list, and blocks whose type is `"text"` hold the string in `block.text`. With the Anthropic Python SDK, open the stream before sending the first `user.message`, then loop and dispatch on the event type:

```python
with client.beta.sessions.events.stream(session_id) as stream:
    client.beta.sessions.events.send(
        session_id,
        events=[{"type": "user.message", "content": [{"type": "text", "text": "Deploy main to staging."}]}],
    )
    for event in stream:
        match event.type:
            case "agent.message":
                for block in event.content:
                    if block.type == "text":
                        print(block.text)
```

`session_id` is the ID starting with `sesn_`. A full client adds cases for tool calls and for `session.status_idle` and `session.status_terminated`, which decide when to leave the loop.